# Reviewer Questions: What the Claude Code CLI Sends on Claude for Government

These answers concern the standalone Claude Code command-line tool signed in through Claude for Government, with the managed settings that connect it to the service in place. Code sessions inside Claude Desktop are a separate topic.

**Does Anthropic receive telemetry from the tool?**
No. Usage telemetry and error reporting to Anthropic are both turned off.

**Is there a gap between first launch and sign-in when telemetry could be sent?**
Two layers of settings cover the whole period. The managed settings disable usage telemetry and error reporting from the first launch. Once the user has signed in, the organization's settings keep both of them off.

**Does the tool make background connections before anyone signs in?**
The managed settings turn these off before sign-in. Three are affected: release notes, update checks, and the official plugin marketplace.

**Where does model traffic go?**
Model inference goes to the Claude for Government gateway, whose address is set in the managed settings. The connection is HTTPS on port 443.

**Is the gateway used for anything besides inference?**
Yes. Claude Code also needs it for sign-in and for organization settings, so the same address serves all three purposes.

**Is the gateway the only destination?**
No. The user's browser needs further hosts to finish sign-in, and connectors that an administrator applies to **Claude Code** add their own addresses.